A TypeScript SDK v2 MCP server counts as verified, by the mcp-builder skill's quality checklist in anthropics/skills, when its build finishes with no errors and its self-check script succeeds against the built output. That script acts as a client, calling the server's tools. The guide runs both steps together:

```bash
npm run build && npm run smoke
```

For packaging, the same checklist wants `#!/usr/bin/env node` as the opening of `src/index.ts`, and it wants `dist/index.js` as the target of `bin`.